A subtitle-translation service caps what each film's job may spend on Claude Managed Agents. Project leads want a chat message at the moment a job runs into its cap, so that they can decide whether to allow more.

The webhook type for this is `session.budget_reached`. Anthropic POSTs it to a subscribed HTTPS endpoint when a session reaches its budget and pauses. It fires at most once for each budget value: a session capped at "500" (amounts are in cents, so $5) emits one such event at most for that cap and sends no reminders while it stays paused. A different budget value can fire its own event.

Subscribe in the Console under Manage -> Webhooks before the jobs start, since earlier events are not backfilled. Deliveries of a single event can still be repeated, so dedupe on the top-level `id`. Changing or removing the budget resumes the session.